**Q: Can someone lay out when the 4.6 models, adaptive thinking, fast mode and the Mythos preview showed up in the C# SDK? I assumed they all shipped together.**

They were spread over four releases of the Anthropic C# SDK:

- Version 12.4.0 (2026-02-05) added Claude Opus 4.6 and adaptive thinking.
- Version 12.5.0 (2026-02-12) enabled fast mode for `claude-opus-4-6`.
- Version 12.6.0 (2026-02-17) added `claude-sonnet-4-6`.
- Version 12.12.0 (2026-04-07) added support for `claude-mythos-preview`.

Fast mode in 12.5.0 was enabled specifically for `claude-opus-4-6`, one week after that model's arrival, so a project on 12.4.0 has Claude Opus 4.6 support but predates fast mode. The `claude-mythos-preview` model followed almost two months after the February releases.